**Q: I thought members I don't implement get disabled automatically. After I overrode `execute`, the model is offered tools my driver can't handle. What changed?**

The override did it. Normally, in the Anthropic TypeScript SDK's beta browser toolset (`browser_toolset_20260801`), a member you don't override is sent to the API as `enabled: false`. Overriding `execute`, the hook that runs on every call, marks all members as served, so every member that is on by default is offered to the model.

Switch off the unserved ones through `configs`:

```ts
const browser = new MyBrowser(backend, {
  configs: { zoom: { enabled: false }, hold_key: { enabled: false } },
});
```

`MyBrowser` is your driver; list each member it doesn't serve.